**Should a new workspace be created with the restricted key attached?**

No. When an AWS KMS key used for Anthropic customer-managed encryption (CMEK) is limited to named workspaces, the work goes in this order:

1. Create the Claude workspace with no key.
2. Edit the key policy so that it lists the workspace.
3. Attach the key.

An existing workspace skips the first step, but the policy edit still precedes the attachment. The value entered in step 2 is the workspace's compartment ID.